To ask the Apollo plugin for leads in Claude Code or Cowork, a user types a slash command followed by an ordinary phrase describing the target customer, such as:

```
/apollo:prospect SDR leaders at companies using Salesforce and Outreach
```

A more detailed phrase also works, for instance "VP of Engineering at Series B+ SaaS companies in the US, 200-1000 employees". That text becomes the `$ARGUMENTS` value read by the user-invocable prospect skill, `/apollo:prospect`.